**How much weight a prompt-cost result can bear: a reading guide for Claude developers**

Numbers about Claude prompt cost come with different grades of evidence. None of the three below is tied to a named model version, and each needs re-measuring on your own eval.

**A benchmark comparison.** Across measured cost-adding prompt patterns, "verify twice" and "be maximally thorough" jointly cost roughly twice what all the rest did combined. That is strong enough to set an order of work: search a prompt for instructions that cause redundant actions, and only then cut words.

**A tie in a small controlled test.** A two-cell ablation runs the cleaned opening text of a prompt by itself and again with one suspect block attached. It is an inexpensive way to learn whether the block is load-bearing. For one forced-reasoning ritual, the two versions landed within 2% of each other on cost and scored identically on the held quality gate. Two cautions travel with that result. The partial-credit diagnostic shifted, so the tie exists relative to the chosen metric. And "dead weight" describes only effects large enough for the test to detect.

**A practitioner's report.** A customer said it reduced output tokens by about 11% with quality flat or better. The customer supplied this figure itself, and it was not produced by a benchmark. Label it that way whenever it is repeated, and treat it as grounds for running the experiment.